# Design note: three entry points for an internal task console

Our console starts Claude Managed Agents sessions, which are stateful interactions with a pre-created agent, from three places. Each place uses the optional `initial_events` array on the create request differently.

**Blank tab.** A user opens a tab without typing anything. We omit `initial_events` (an empty array behaves the same). The session is registered in `idle`, nothing runs, and the sandbox is provisioned only when the session first needs it. The first `user.message` is sent later.

**Quick task box.** The user types a request and presses Enter. We include it as a `user.message`, which starts the agent loop during creation and gives us a session that is already `running`.

**Outcome form.** The user describes a result and supplies a rubric. We send exactly one `user.define_outcome` event, and creation is the only call required. The form makes the rubric mandatory and allows a single outcome, because a missing `rubric` returns 400 and a second `user.define_outcome` does too.

**Shared rule for the spinner.** The UI sets its "working" indicator from `status` on the create response. It must not wait for an `idle -> running` change after seeding, since seeded sessions skip `idle` at creation and such a wait never ends.

**Rejected proposals.**
- Pre-approving tool calls by seeding `user.tool_confirmation`, or pre-filling `user.tool_result` or `user.custom_tool_result`. All three are refused, as there is no agent turn yet.
- Seeding `user.interrupt` to create a "paused" session. It is refused because no turn is in progress, and the blank-tab path already yields an idle session.

Only `user.message` and `user.define_outcome` are accepted, and our client caps the list at the platform's limit of 50.